When one Claude Managed Agents workload is trusted less than another, its access should not extend to the other's vault, the store of credentials that agents use. On Claude Models on Google Cloud (Anthropic managed), where Managed Agents is in beta, an IAM role spans all of a project's workspaces, so workspaces alone do not keep the two apart. Give each trust level its own Google Cloud project, and keep its vaults and workloads there.